Swift code built on Apple's `LanguageModelSession` API can use Claude through Anthropic's Apple Foundation Models package. Code written for the OpenAI SDK can reach Claude through OpenAI SDK compatibility. In both cases the developer works with another framework's interface rather than the Claude Messages API directly. Anthropic groups these under libraries and integrations, while general-purpose Messages API access is the role of its client SDKs.